**What role does the Patrick J. McGovern Foundation see for AI in philanthropy, and to what end?**

It sees two roles. Anthropic's case study says the Patrick J. McGovern Foundation (PJMF) positions AI as both an operational enabler and a programmatic lever. The operational side covers tools such as Grant Guardian, which uses Claude to standardize the financial review of grant applicants. The programmatic side concerns helping grantees use AI in their mission-driven work, and PJMF also trains other funders to evaluate grant proposals that incorporate AI. According to the case study, PJMF is working toward a future where all philanthropic organizations, regardless of size or resources, can make more informed decisions and support innovative solutions to the world's most pressing challenges.